**Cleaning up after a refused domain entry update in Claude Tag**

A refused update leaves a Bundle's domain entry doing its old job: whatever it allowed or blocked earlier is still allowed or blocked. When the refusal happened because a second entry has the same `match` and `action`, decide whether that second entry takes the place of yours. If so, delete the entry whose update failed. The Claude Tag API, in beta for Claude Enterprise organizations only, puts the second entry's ID in `error.details.domain_id` and labels this `409` response `domain_already_exists`.